`input.url` in a driver's `navigate` method holds one of four things: `"back"`, `"forward"`, `"reload"`, or a URL that your URL policy allowed. This applies to Claude's beta browser toolset in the Python and TypeScript SDKs, where the driver operates the browser and the URL policy is your function for checking `navigate` URLs. The URL arrives as Claude wrote it, so a scheme may be absent. In Anthropic's example, the backend wrapper's `goto` and the policy each add `https://` in that case.

```python
page = self.backend.goto(input.url, input.tab_id)
```